**Q: I've already wired up the roles endpoints in Anthropic's Compliance API, which sit under an organization's path. Compliance groups must be nested under the organization the same way, right?**

They aren't. Roles are reached through `/v1/compliance/organizations/{org_uuid}/roles`, but compliance groups have their own path directly under `/v1/compliance`, with no organization identifier in the URL:

```
GET /v1/compliance/groups
GET /v1/compliance/groups/{group_id}
GET /v1/compliance/groups/{group_id}/members
```

The first endpoint lists compliance groups, the second gets one group by its `{group_id}`, and the third lists that group's members.